The Claude Tag console runs a connection check when an admin registers a gateway's audience address, which is the gateway's public address. An admin can skip the check, but only with a recorded reason. Skipping does not relax the address rules: the console accepts only `https://` plus a lowercase host name on the standard port, with no path, query string or trailing slash, whether or not the check runs. The README of `anthropics/claude-tag-wif-gateway-sample` describes this behavior.